**Confirming that External Storage was activated after verification**

After a bucket registered as External Storage passes verification and the organization activates it, the Claude Compliance API activity feed gains an entry for that step. An administrator who wants to know whether activation took place looks for the type `org_external_storage_activated`. The following request filters the feed to those entries:

```
GET /v1/compliance/activities?activity_types[]=org_external_storage_activated
```